**Q: If a Claude API key leaks I can just shorten its lifetime afterward, right? Anything else that limits the blast radius?**

No, that step has to come first. The expiration of a Claude Developer API key is chosen when you create the key in the Claude Console, and it can't be changed later. Setting one up front caps how long a stolen key stays usable.

A second control limits where a leaked key works: IP allowlisting, which is in beta. Turn it on ahead of time as well.

Once you suspect a leak, don't wait for the expiration to arrive. Open the API keys page in the Console (`platform.claude.com/keys/api-keys`) and disable or delete the key. Disable can be undone, while Delete is permanent.